Tidying the startup code of a food-truck menu writer, a PHP developer spots a tracing line that looks optional. The app already hands OpenTelemetry a tracer provider for its Claude calls, so he is about to delete the second setter on the builder.

That line should stay. For tracing with the Anthropic PHP SDK, the `Sdk::builder()` chain sets two things: the tracer provider, which produces spans, and a propagator, which writes trace context into request headers. OpenTelemetry for PHP registers no propagator when it is built in code, so the application supplies one:

```php
use OpenTelemetry\API\Trace\Propagation\TraceContextPropagator;
use OpenTelemetry\SDK\Sdk;

Sdk::builder()
    ->setTracerProvider($tracerProvider)
    ->setPropagator(TraceContextPropagator::getInstance())
    ->buildAndRegisterGlobal();
```

Since the menu writer assembles OpenTelemetry in its own PHP code, removing `setPropagator(...)` would leave it with none registered.